**Why a second pause can follow the first**

A script from Claude Opus 5.6 might ask for a file's size and then pick a reader tool based on the answer. Returning the size lets the code pick up where it stopped, and the code then reaches its next tool call. The Claude API replies with another pause and new programmatic `tool_use` blocks. When no call remains, the reply instead completes the code execution, and the model goes on with its turn. Those are the two possible outcomes of every continuation response in programmatic tool calling, which needs `code_execution_20260120` or later.